**Q: Our security team was handed a spec sheet for Claude Fable 5, but the model we were approved for is Claude Mythos 5. Do I need to track down a separate set of numbers?**

The Fable 5 sheet applies. Claude Mythos 5 is the same model as Claude Fable 5, and the two share specifications and pricing. What sets Mythos 5 apart is who can use it and why: Anthropic offers it for defensive cybersecurity work, and only to organizations verified through Anthropic's verification programs. On the Claude API it has its own model ID, `claude-mythos-5`. The shared figures include a 1M-token context window, 128K tokens of maximum output, and base prices of $10 per million input tokens and $50 per million output tokens.